A developer is designing the database table for a podcast production tool that stores episode briefs with Anthropic. She wants columns for name, size, and upload time, and wonders what she gets back after sending a brief.

An upload to the Claude Files API responds with a file object that carries those details:

```json
{
  "id": "file_011CNha8iCJcU1wXNR6q4V8w",
  "type": "file",
  "filename": "document.pdf",
  "mime_type": "application/pdf",
  "size_bytes": 1024000,
  "created_at": "2025-01-01T00:00:00Z",
  "downloadable": false,
  "expires_at": null
}
```

Her name, size, and time columns map to `filename`, `size_bytes`, and `created_at`. The `id` is the value that Messages requests pass as `file_id`, and `type` is `"file"`. A column for `expires_at` has to allow an empty value, since the field can be `null`. The `downloadable` field is `false` for files she uploads, and `mime_type` records the format.